# Five mistaken beliefs about agent identity tokens

A self-hosted Claude Managed Agents server can sign a short-lived JWT, the agent identity token, and send it with an agent's MCP calls. These five assumptions about it are wrong.

**"Seeing the same `jti` twice means a replay attack."** One tool listing or tool call can take several requests, all with the same token. The receiving MCP server or gateway should accept a repeated `jti`.

**"A gateway should forward the token so that the tool knows who called."** A gateway should never pass the token on. It calls each tool with its own credential.

**"If `actor_sub` names a person, that person approved the call."** With single sign-on, a tool call's token can carry `actor_sub` and `actor_iss`, which name the caller that created the session. They record no approval, since the model chooses each call.

**"No secret can reach the model through a tool result."** The server doesn't hand the token to the model or to the worker that runs shell and file tools, whether the MCP entry uses `auth` or `agent_token_header`. It also turns a simple echo of the token into `[agent token removed]`. The protection stops there. An MCP server can write the token into a tool result in pieces or in another encoding, where the model, the worker and anyone else who can read the session's events can see it. A secret stored in a vault isn't removed at all, even when echoed plainly.

**"Archiving the agent kills its tokens at once."** Archiving the agent, or removing the MCP server entry from it, stops new tokens. A token that was already sent remains valid until its `exp`, at most 5 minutes by default.